# An Operations Lead Asks Who Approves the Agent's Tool Calls

Before a Rust service built on Claude Managed Agents (beta) went live, the operations lead put four questions to its developer.

**"How does our code see that a call is waiting?"** Through a match guard. Only calls whose `evaluated_permission` is `Ask` enter these arms, and other built-in or MCP calls drop to `_ => {}`.

```rust
use anthropic::types::beta::sessions::events::{
    BetaManagedAgentsAgentEvaluatedPermission as Permission,
    BetaManagedAgentsStreamSessionEvents as Event,
};

// Arms of the match inside the stream loop:
Event::AgentToolUse(call) if call.evaluated_permission == Some(Permission::Ask) => {
    confirm(&call.id, approve(&call.name, &call.input)).await?;
}
Event::AgentMcpToolUse(call) if call.evaluated_permission == Some(Permission::Ask) => {
    let name = format!("{}/{}", call.mcp_server_name, call.name);
    confirm(&call.id, approve(&name, &call.input)).await?;
}
```

**"Who decides?"** Our own `approve` function, which asks a person or applies a rule that we wrote. It denies when nobody is watching the run, and it never allows every paused call. For an MCP tool it receives `server/tool`, assembled from the event's `mcp_server_name` and `name` fields, together with `call.input`.

**"Does each kind of tool need its own reply?"** No. Our `confirm` closure sends `BetaManagedAgentsEventParams::user_tool_confirmation(id, decision)`, which answers `AgentToolUse`, `AgentMcpToolUse` and `AgentCustomToolUse` calls alike. It passes the call's `id` and either the `Allow` or the `Deny` variant of `BetaManagedAgentsUserToolConfirmationResult`.

**"Custom tools run in our process. Could a refused one still execute?"** It can't. If the event arrives with a permission of `Deny`, the server answers the call and we send nothing. If it arrives as `Ask` and we refuse, we send the `Deny` confirmation and leave the call out of our map of approved calls, so nothing later picks it up to run.